The Bitrise MCP plugin, listed in the Claude marketplace for managing mobile CI/CD on Bitrise from an AI assistant, includes seven tools for CodePush deployments. Their names all begin with the prefix `codepush_`. They are `codepush_create_deployment`, `codepush_get_deployment`, `codepush_list_deployments`, `codepush_update_deployment`, `codepush_promote_deployment`, `codepush_rollback_deployment`, and `codepush_delete_deployment`, and each name states the action that the tool performs on deployments.